**Tracing an authorized MCP request back to its start**

An authorized MCP request depends on a chain of earlier steps. It carries an access token, which came from a token request following the OAuth 2.1 authorization flow. Ahead of that, the client fetched metadata from the authorization server. It found that server's URL in protected resource metadata served by the MCP server, and it went looking for that document after an unauthenticated request drew a 401. Read from the 401 forward, this chain is the example authorization discovery flow of the Model Context Protocol (MCP) specification, version 2026-07-28.